`user_signed_in_sso`, `user_signed_in_google` and `user_signed_in_apple` are events in Claude Enterprise audit logs that record a sign-in and its method. The single sign-on (SSO) event lists the relevant SSO `domain` in its event info, while the Google and Apple events list the `email_address` used. `user_signed_out` records a user signing out of their account. `user_name_changed` records a change to the name on an account, with `old_name` and `new_name` as event info.